An update session request with no changes resets a session's idle time on a self-hosted Claude Managed Agents server. An administrator sends it, one request for each session that is idle or `paused`. When the agent is paused, wait for its status to reach `paused`, and send the requests just before unpausing. Without the reset, a session past its idle limit can lose its `/workspace` files soon after the unpause.